**Keeping intermediate tool data out of the model's context**

Suppose an agent has to read thousands of log entries from one Model Context Protocol (MCP) server and create tickets on another. The log data and ticket creation can flow between the two servers without the model reading any of it. To get this, the model writes code, a sandbox runs that code, and the MCP host, acting as a broker, catches every function call and routes it to the right server. What comes back to the model is the sandbox's output alone, for example one `console.log` summary line. This MCP pattern is programmatic tool calling, or code mode.